A team that is satisfied with its executor model but wants a newer advisor in the beta advisor tool needs a value that its executor won't reject. One model is accepted as advisor by all executor models. Before switching, review any code that logs or displays the text of the advice, because this advisor sends its advice back in encrypted form. The model is Claude Fable 5.2, selected by putting `claude-fable-5-2` in the `model` field of the advisor tool definition.